The top level of `$OUTPUT_DIR`, the capture directory given to each Bash command, is the only location whose files the Claude API's code execution tool returns. A file saved elsewhere gets no `file_id` in the result, but it is not discarded: it remains in the container. To retrieve it, reuse that container by passing its ID in the `container` request parameter, and ask Claude to copy the file into `$OUTPUT_DIR`.